Running many subagents from a single script in Claude Code is possible under the HIPAA configuration of a Claude Enterprise organization, but only after an Owner enables it. The feature is called dynamic workflows, and its switch is in **Organization settings > Claude Code**, where it is off by default. Once enabled, it carries the Covered status under the Business Associate Agreement (BAA) for local sessions on a member's computer, which means members may use it to process protected health information (PHI).